**`claude_desktop_config.json` locations**

`claude_desktop_config.json` is the file where Claude for Desktop is configured with the Model Context Protocol (MCP) servers it should use. Its location depends on the operating system:

- macOS: `~/Library/Application Support/Claude/claude_desktop_config.json`
- Linux: `~/.config/Claude/claude_desktop_config.json`
- Windows (PowerShell form): `$env:AppData\Claude\claude_desktop_config.json`

The file is edited in a text editor. If it does not exist yet, create it at that path.